`source_system` and `source_ref` are two columns carried by every tab of the consolidated dataset in the claude-for-manufacturing plugin. They exist so that a skill can meet the contract's rule to always name which source a number came from. `source_ref` holds a file and row, or a connector record ID; the contract's worked example shows `prod-output-20260907.csv:412` beside the system `mes_export`. A figure that a skill reads from a raw export carries its file and row in the same way.